Three Kubernetes customizations, namely the egress gateway, a custom sandbox image and the Files API, each add an image build and push to every upgrade of self-hosted Claude Managed Agents. The gateway's image takes the tag that the new release's other images use. Your sandbox image is rebuilt after you compare its Dockerfile with `kubernetes/sandbox/Dockerfile` in the new archive. The Files API, when used to copy files in and out of sandboxes, needs `cma-filesync` built from the new archive.